**Keeping highlighted text when interrupting**

Ingrid, a technical writer, works in Claude Code's fullscreen mode. She drags the mouse over a paragraph of output that she wants to keep, notices Claude heading in the wrong direction and hits Esc. In older versions her highlight vanished, so she trained herself to copy first and interrupt second.

Claude Code 2.1.234 (August 17, 2026) changed this. Esc in fullscreen mode stopped clearing a mouse text selection: it interrupts or dismisses as usual, and the selection stays highlighted. Ingrid can stop Claude right away and still find her paragraph selected.

For people who want a key that removes the highlight, the same release added the `selection:clear` keybinding action, so a key can be bound to clear an in-app text selection.